An error from sending `speed: "fast"` to a `claude-opus-5-5` deployment on Claude in Microsoft Foundry can be surprising, because Claude Opus 5.5 does support fast mode. The cause is that support is judged by the deployment: any `speed` value it lacks is refused, whatever the model itself can do. The fix is to drop `speed` and send the request to a deployment of the fast mode model, `claude-opus-5-5-fast`.